Two forms of Claude Code's `Unable to resize image` error point at a problem with the file itself. The first says `its pixels could not be decoded`, because the file may be damaged or use an encoding Claude Code cannot read, and that the image is over the API limit; re-save it as a PNG or JPEG and try again. The second says `the file is incomplete, damaged or 0 pixels wide or high`. If the file is still being written, read it again later. If it isn't, get a new copy.